"Qualified" is the zero data retention (ZDR) eligibility of cache diagnostics, the Claude API feature that identifies where a prompt prefix diverged between consecutive requests. Under it, your prompts and Claude's outputs are not stored. The feature does briefly retain a fingerprint, made of cryptographic hashes and token-count estimates, so the next request can be compared. Restrictions apply to Covered Models.